**Two JWTs, two audiences**

The identity provider behind a board-game rules assistant already mints a token that the SDK uses to sign in. Adding a way for game publishers to pay, the developer wonders whether the same token can be sent to `auth.claude.com`.

Usually it can't. Linked billing (beta on the Claude API) authenticates requests to `auth.claude.com` with a client assertion, a JWT that the developer's identity provider issues for the OAuth app's **Expected audience**. The existing token is the federation JWT, which the SDK and CLI use for the operator service account, and its audience normally has to differ. Have the provider issue both and store them apart: the client assertion goes in the file named by `CLIENT_ASSERTION_FILE`, and the federation JWT goes in the file named by `ANTHROPIC_IDENTITY_TOKEN_FILE`.